An engineer automating edits to an employee handbook records where every target paragraph sits, runs a first script successfully, and then finds that the second script points at the wrong places. The recorded positions went stale. The docx skill in the resume-generator demo of the anthropics/claude-agent-sdk-demos repository anticipates this: line numbers change after each script run.

Its rule for Claude is to always grep `word/document.xml` immediately before writing a script. That file holds the main contents of an unpacked .docx document, and grep is the text search used on it. The fresh search does two jobs. It gives the current line numbers, and it verifies the text content. Because the skill implements tracked changes in batches of 3-10, with one script per batch, the search is repeated ahead of every batch's script instead of being done once at the start.